An office manager at a small engineering firm wants to know exactly what a doctor-search add-on for Claude can do before she recommends it to colleagues who recently relocated. The listing for Vital Care Finder in the Claude marketplace answers this by naming its tools, the functions the plugin provides. There are two:

```
find_doctor
find_insurance_plan
```

The listing describes the plugin as finding and comparing US doctors by specialty, medical need, location, and insurance plan, with an insurance carrier or plan serving as an optional filter. No booking tool appears in the list, which fits the listing's statement that Vital Care Finder does not book appointments or guarantee coverage. She can tell colleagues to confirm those details with the provider and insurer.